Each weekday, a release coordinator named Adaeze spends her first half hour clicking through Slack threads, opening every linked ticket and pull request, and pasting notes into the channel.

A scheduled job in Claude Tag does this for her. It is a type of routine, the standing work Claude runs in a channel, and she creates it by describing both the schedule and the work in one message:

```text
@Claude every weekday at 9am, read the open threads in this channel, check the tickets and pull requests linked in them, and post a one-line status per item. Skip anything with a ✅ reaction.
```

The phrase "a one-line status per item" names the output format, which keeps recurring posts scannable. Because Claude Tag schedules run in UTC, Adaeze should also add her timezone, as in "9am Eastern". A scheduled job can run at most once an hour.